The Account portal is the part of the Claude for Government web portal where a person looks at their own information. Anyone with a Claude for Government account can use it to check account details, usage limits, and active sessions. Its scope is personal: it is not a tool for managing other people, and nothing a user does in the Account portal affects any other user.